**datarobot-agent-assist-build**

`datarobot-agent-assist-build` belongs to the DataRobot Agent Skills plugin in the Claude marketplace. Its stated use is when the user wants to design, build, code, or deploy an AI agent on DataRobot. The description lists terms whose mention signals that the skill applies, among them `agent_spec.md`, dress rehearsal, the DataRobot agent template, LangGraph, CrewAI, LlamaIndex, and NAT.